Anyone who assumes that a self-set spend limit on the Claude API always shows up as an HTTP 400 `invalid_request_error` will miss one case. Some over-limit requests can be answered with status 429 and a `retry-after` header. These are Claude Code requests that exceed the limit on one particular workspace, whose limits are evaluated apart from the others: the Claude Code workspace.